The CMEK search gap on Claude Enterprise has a cutoff of December 10, 2026. CMEK means customer-managed encryption key, a key that your organization supplies. If you added it before the cutoff, content added from key setup up to that date might be absent from search results until it's next updated. A separate gap has no such date: content added on the day you add your key might also be missing until its next update.